# Questions and answers: why Claude Code v2.1.287 matters on Google Cloud's Agent Platform

Two behaviors of Claude Code on Google Cloud's Agent Platform (formerly Vertex AI) depend on whether users run v2.1.287 or later.

**How did context windows work before that version?**
Before v2.1.287, the Fable models and Opus 4.7 and later defaulted to a 200K window on Agent Platform. A `[1m]` suffix on the model ID was how they reached the 1M token window.

**Which models get 1M tokens without a suffix now?**
Fable models, Sonnet 5 and later, Haiku 5.5, and Opus 4.7 and later all use the 1M window by default. An ID such as `claude-opus-4-8` needs nothing appended.

**Can we stay at 200K?**
Yes. Set `CLAUDE_CODE_DISABLE_1M_CONTEXT=1`.

**What else needs v2.1.287?**
Applying a model allowlist to the startup model checks does. These checks run at launch to test whether the project can use the planned models, and they can fall back to an earlier or lower-tier model when an unpinned default is unavailable. Setting `enforceAvailableModels` in managed settings limits both the checks and that fallback to what `availableModels` permits.

**How should the allowlist be written?**
Use Agent Platform model IDs, because each entry is compared with the ID the checks would send. These managed settings allow Opus 4.8 and Sonnet 4.6:

```json
{
  "availableModels": ["claude-opus-4-8", "claude-sonnet-4-6"],
  "enforceAvailableModels": true
}
```

**Do both of those models get the 1M window automatically?**
Opus 4.8 does. Sonnet 4.6 reaches it when its `[1m]` variant is selected.